Printing a haiku from `claude-opus-5-6` as it streams and then dumping the finished message as JSON can be done with a single request in async Python. The loop reads text from `text_stream`, and afterwards `get_final_message()` is awaited, both inside one `async with` block. The Anthropic Python SDK context manager that supplies them is `client.messages.stream(...)`.

```python
import asyncio
from anthropic import AsyncAnthropic

client = AsyncAnthropic()


async def main() -> None:
    async with client.messages.stream(
        model="claude-opus-5-6",
        max_tokens=1024,
        messages=[{"role": "user", "content": "Write a haiku about rain."}],
    ) as stream:
        async for text in stream.text_stream:
            print(text, end="", flush=True)
        message = await stream.get_final_message()
        print(message.to_json())


asyncio.run(main())
```